**What the stub plugin claims to cover**

The stub plugin for Claude, an accounting plugin in the Claude marketplace, is presented as reaching every operation of the stub application. Its listing states: "Do any accounting operation via MCP, if it's possible in the application it's possible by AI." MCP, the Model Context Protocol, is the route the listing names for these operations. The claim of full coverage is made by the listing itself, and its condition is that the operation must be possible in the application.